Stop sequences are a Messages API feature that the Claude for Foundation Models Swift package does not offer. The package, which is in beta, makes Claude usable as a server-side model in Apple's Foundation Models framework and surfaces only what the framework's provider protocol can express. That protocol has no representation for stop sequences, so an app using the package has no way to supply them with a request to Claude.